Exactly 2 funds or ETFs is the number that one Morningstar skill for Claude takes when it runs a comparison. The work opens with a Markdown structural snapshot, in keeping with a structural-first Morningstar analysis. Targeted follow-up analysis is supported from there, and self-contained HTML can be generated. This skill is fund-comparison, included in the Morningstar plugin on the claude.com marketplace.